**I figured an API course wouldn't touch Claude Code at all. Do I have to look somewhere other than Claude Academy's "Building with the Claude API" for that?**

Claude Code is part of that course. "Building with the Claude API" has a module titled "Anthropic apps - Claude Code and computer use", made up of four lessons: Anthropic apps, Claude Code setup, Claude Code in action, and Enhancements with MCP servers (MCP is the Model Context Protocol). You'll find it directly after the Model Context Protocol module and before Agents and workflows.